**No automatic upgrade when a model is retired**

An agent left on a retiring Claude model stays on it, and failures follow the retirement: session creation returns a 400 error, new turns in existing sessions fail, and scheduled deployments stop starting sessions. No automatic upgrade exists in the Claude Managed Agents beta to prevent this. Teams handle their agents, agent lists, sessions and scheduled deployments themselves, and the deadline for that work is the retirement date, published on the Model deprecations page.